Priya, an equity research associate, has gathered a few scripts and a reference document for a reusable package that teaches Claude her team's way of working. The short metadata block at the top of the main file is done, and she is unsure what belongs below it.

The skill-creator skill, in the financial-analysis vertical plugin of Anthropic's GitHub repository anthropics/financial-services, covers this. A skill is a self-contained package built around a required SKILL.md file. Its body, the Markdown under the YAML frontmatter, should hold instructions for using the skill and its bundled resources, meaning the optional `scripts/`, `references/` and `assets/` files.

Priya therefore explains how to do the work and how to use her scripts and reference document, in imperative or infinitive form. Information about when to use the skill goes in the frontmatter `description`, because the body loads only after the skill triggers.